`agents.create`, `agents.update` and `agents.archive` are the write permissions for agents on Claude Models on Google Cloud (Anthropic managed), where Google Cloud IAM checks one `claude.googleapis.com` permission per API route. Each maps to one route:

- `agents.create`: `POST /v1/agents`
- `agents.update`: `POST /v1/agents/{agent_id}`
- `agents.archive`: `POST /v1/agents/{agent_id}/archive`

Among the three predefined roles, only `roles/claude.admin` and `roles/claude.user` include them, and `roles/claude.viewer` has none. Archiving an agent is supported, while deleting one is not.